**Our team runs a fair amount of traffic through the Claude API, and tier reshuffles make me nervous. My understanding is that nobody lost rate limit headroom when Anthropic moved to three tiers. Is that right?**

That matches what Anthropic said. In its June 26, 2026 announcement of the move to three Claude API usage tiers (Start, Build, and Scale), Anthropic stated: "Most organizations move to a higher tier, and nobody ends up with lower limits than before." Note that the higher tier applied to most organizations, not all of them, while the statement about not ending up with lower limits covered everyone. Your own tier and current limits appear in the Claude Console if you want to confirm where your organization landed.